The dispatcher manages sandboxes in self-hosted Claude Managed Agents on Kubernetes. For an upgrade, once sessions have finished, stop it and then end the sandbox pods while your servers are still up:

```bash
kubectl -n cma scale deployment cma-dispatcher --replicas=0
kubectl -n cma wait --for=delete pod -l anthropic.com/role=dispatcher \
  --field-selector=status.phase=Running --timeout=2m
kubectl -n cma delete pod -l anthropic.com/role=sandbox
```

Every environment needs the same commands, with the namespace after `-n` as the only change.